# Lab: change one list, observe one result

This lab uses Claude Managed Agents (beta) and the Python SDK. You need an agent whose `web_fetch` tool is enabled with `example.com` in `allowed_domains`, the tool's own allowlist. That entry covers `example.com` and all of its subdomains. The environment's `allowed_hosts` list matches differently, and each round varies it. Put the full URLs to fetch in a user message, because `web_fetch` opens only URLs that have already appeared in the session.

**Round 1: wildcard only.**

```python
environment = client.beta.environments.create(
    name="lab-wildcard",
    config={
        "type": "cloud",
        "networking": {
            "type": "limited",
            "allowed_hosts": ["*.example.com"],
        },
    },
)
```

The session is created, because the creation check counts `example.com` as within `*.example.com`. The wildcard matches subdomains only, however, so the tool returns nothing from `example.com` itself.

**Round 2: bare host only.** With `["example.com"]`, the environment matches that exact host, and `www.example.com` is outside it.

**Round 3: both.** `["example.com", "*.example.com"]` is the right setting when an agent needs a site and all of its subdomains. In any other case, list exact hosts.

**Round 4: an unrelated host.** Set `allowed_hosts` to `["example.org"]`. The tool's entry now falls outside the list, and creating a session fails with a 400 error. A session update that adds such an entry fails the same way. A deployment behaves differently: a session it starts, on its schedule or by a manual run, is created anyway, and the tool returns nothing from hosts outside `allowed_hosts`.

**Round 5: no tool list.** Remove `allowed_domains`. The tool returns pages only from hosts in `allowed_hosts`. Restore the tool's list afterward, since it should be set as well.

**Cleanup note.** Every host you added for `web_fetch` was also open to code in the sandbox.